A news summarizing service on Claude Platform on AWS has an old Amazon S3 bucket that shows as **Draining** and whose IAM roles were removed. A developer starting a new workspace decides to reuse it, reasoning that the Claude Console will reject the save if anything is broken.

That safety net may be missing. With customer-owned storage for Enterprise Frontier Safeguards (EFS), a beta feature, **Draining** marks a bucket that no workspace uses now but one did. Anthropic doesn't check a **Draining** bucket before the save in two cases: on Claude Platform on AWS, and when the bucket's roles have fixed names. The save can then succeed although Anthropic can't write to the bucket.

Once a bucket's roles are gone, it shouldn't be selected for any workspace until they are back. The developer gets the roles restored first and selects the bucket afterward.